**Q: What was wrong with how Wedia's images got tagged before Claude? Couldn't people just label them by hand?**

A: People did label them by hand, and the volume made that a problem. Wedia Group sells digital asset management (DAM) software to clients that include major enterprises and brands. Those clients generate thousands of images and videos every month, and all of it has to be tagged, organized and made searchable in the DAM system. According to Anthropic's case study on Wedia, manual tagging at that volume had two drawbacks: it was time-consuming, and it led to metadata that was inconsistent or incomplete.